**Unpausing a Managed Agents deployment with a gcloud access token**

An access token from `gcloud auth application-default print-access-token` can authorize a request that unpauses a Managed Agents deployment. In this form of the call, the workspace ID is a segment of the URL, placed after `workspaces/`:

```bash
curl https://claude.googleapis.com/v1/projects/$ANTHROPIC_GOOGLE_CLOUD_PROJECT/locations/global/workspaces/$ANTHROPIC_GOOGLE_CLOUD_WORKSPACE_ID/invoke/v1/deployments/$DEPLOYMENT_ID/unpause \
    -X POST \
    -H 'Content-Length: 0' \
    -H 'anthropic-version: 2026-10-21' \
    -H 'anthropic-beta: managed-agents-2026-04-01' \
    -H "Authorization: Bearer $(gcloud auth application-default print-access-token)"
```

The command is the Google Cloud (Anthropic managed) version of the beta endpoint Unpause Deployment.